Document visibility is limited to the user's own organization, according to the Claude marketplace listing of a connector that sends contracts to attorneys for review. Access works through an account with the law firm, which can be an existing one or a new one created during the connection step. The firm making this statement is General Legal, and the product is the General Legal connector.